**Q: Do NDAs, vendor agreements and SaaS contracts each need their own command in Claude for Legal?**

They share one. In the commercial-legal plugin of Anthropic's Claude for Legal, a single command reviews a vendor agreement, an NDA or a SaaS subscription:

```
/commercial-legal:review
```

Three skills stand behind that command: vendor-agreement-review, nda-review and saas-msa-review. When the result has to go to people outside the legal team, the plugin's stakeholder-summary skill translates a review into a summary for business stakeholders. That skill has no slash command of its own. Each review is a draft that a lawyer checks, verifies and takes professional responsibility for.